`ContactInfoSchema` below is a Zod object with four fields, used with structured outputs in the Claude TypeScript SDK so that Claude Opus 5.6 returns contact data as schema-shaped JSON.

```typescript
const ContactInfoSchema = z.object({
  name: z.string(),
  email: z.string(),
  plan_interest: z.string(),
  demo_requested: z.boolean()
});

const response = await client.messages.parse({
  model: "claude-opus-5-6",
  max_tokens: 1024,
  messages: [{ role: "user", content: "Extract the key information from this email: John Smith (john@example.com) is interested in our Enterprise plan and wants to schedule a demo for next Tuesday at 2pm." }],
  output_config: { format: zodOutputFormat(ContactInfoSchema) }
});
```

Afterwards `response.parsed_output` contains `{ name: 'John Smith', email: 'john@example.com', plan_interest: 'Enterprise', demo_requested: true }`. Import `z` from `zod` and `zodOutputFormat` from `@anthropic-ai/sdk/helpers/zod`.